**A fixture for the finished conversation**

Noor maintains a merge-queue bot and wants a known-good history to compare with what her loop produces after a slow test run. With async tools in the Claude API, the exchange takes three requests, and the third carries everything. Her loop builds this history one request at a time: the task, the `run_tests` call `toolu_01`, its running result, Claude's text and `wait` call `toolu_02`, and a message that answers both calls. In the Python SDK:

```python
import anthropic

client = anthropic.Anthropic()

response = client.messages.create(
    model="claude-opus-5-6",
    max_tokens=1024,
    tools=[
        {
            "name": "run_tests",
            "description": "Run the test suite of one package. A run takes minutes.",
            "input_schema": {
                "type": "object",
                "properties": {"package": {"type": "string"}},
                "required": ["package"],
            },
        },
        {"type": "wait_20261101", "name": "wait"},
    ],
    messages=[
        {"role": "user", "content": "Run the tests of the api package and tell me what failed."},
        {"role": "assistant", "content": [
            {"type": "tool_use", "id": "toolu_01", "name": "run_tests",
             "input": {"package": "api"}},
        ]},
        {"role": "user", "content": [
            {"type": "tool_result", "tool_use_id": "toolu_01",
             "content": "Started job 12. The tests are still running.",
             "status": "running"},
        ]},
        {"role": "assistant", "content": [
            {"type": "text", "text": "The tests are running."},
            {"type": "tool_use", "id": "toolu_02", "name": "wait", "input": {}},
        ]},
        {"role": "user", "content": [
            {"type": "tool_result", "tool_use_id": "toolu_02",
             "content": "A result arrived."},
            {"type": "tool_result", "tool_use_id": "toolu_01",
             "content": "227 passed, 1 failed: test_login"},
        ]},
    ],
)
```

The last block is the late result, a second result for `toolu_01`. It's final, so it has no `status`.